**`claude_agent_sdk`: a minimal Python agent**

The `claude_agent_sdk` module of the Python Claude Agent SDK supplies the names a small agent imports: `query`, `ClaudeAgentOptions`, `AssistantMessage` and `ResultMessage`. The script defines `async def main()`, iterates over `query` with `async for`, and launches the function through `asyncio.run(main())`. This version asks Claude to find and fix crash bugs in `utils.py`.

```python
import asyncio
from claude_agent_sdk import query, ClaudeAgentOptions, AssistantMessage, ResultMessage


async def main():
    async for message in query(
        prompt="Review utils.py for bugs that would cause crashes. Fix any issues you find.",
        options=ClaudeAgentOptions(
            allowed_tools=["Read", "Glob"],
            permission_mode="acceptEdits",
        ),
    ):
        if isinstance(message, ResultMessage):
            print(f"Done: {message.subtype}")


asyncio.run(main())
```